If a refusal cuts off a Claude response in the middle of a text passage and a retry continues it, the fallback model carries on writing that text directly, and thinking doesn't stay on. Had the partial output stopped right after a result from a server or MCP tool, thinking would remain on. This rule applies to fallback credit redemption, a Claude API beta whose supported models include `claude-sonnet-5-6` and `claude-mythos-5-2`.